The Upwork plugin for Claude includes tools whose names describe an action to take. Among them are the following five:

```
upwork__invite_freelancer
upwork__end_contract
upwork__boost_profile
upwork__confirm_draft
upwork__confirm_attachment_upload
```

The verbs in these names are invite, end, boost and confirm, and confirm appears twice, once for a draft and once for an attachment upload.